`claude plugin update` is the shell command that updates a single Claude Code plugin right away. It takes the plugin's name and the name of its marketplace, joined by `@`:

```bash
claude plugin update <plugin>@<marketplace>
```

Inside a session, the equivalent is **Update now**: run `/plugin`, open the plugin on the **Installed** tab, and select that item.